To get objects inside objects from Claude structured outputs in Java, you might want a response such as `{"composedA": {"a": "hello"}, "composedB": {"b": "world"}}`. With the Claude Java SDK, which builds the JSON schema from your classes, the way to get it is to declare fields whose types are other schema classes. This pattern is composition, and it differs from inheritance, which gives flat output.

```java
static class A { public String a; }
static class B { public String b; }

static class Composed {
    public A composedA;
    public B composedB;
}
```